**Which launcher Claude Code uses when a variable and a setting both name one**

On macOS and Linux (Claude Code v2.1.210 or later), a corporate launcher for background processes can be named in user or managed settings with `processWrapper`, and a per-session override exists as well. If both are present, the override wins. Background sessions are a separate case, since they run under whichever launcher the background service had when it started. The overriding variable is `CLAUDE_CODE_PROCESS_WRAPPER`.